**Is CMEK all-or-nothing at the organization level for Legacy ZDR customers?**

No, the change is made per workspace. A Claude Platform organization on legacy zero data retention (Legacy ZDR) can use a customer-managed encryption key (CMEK) in a workspace that it switches to **Standard data retention** (30 days). Every other workspace keeps Legacy ZDR.

Say you have one workspace for a search feature and another for a writing assistant. Switching the search workspace and attaching a key there leaves the writing assistant on Legacy ZDR. Choose the workspace carefully, because retention can't be turned off in it once the key is attached. Returning that traffic to no retention means creating a new workspace and moving the traffic over.